A product team whose code branches on the kind of comment a user left needs the label in a predictable place. On Claude Platform, the team gets this by writing a JSON schema for the answer and sending it along with the content to be sorted. Claude returns a response in the shape of that schema, so the program can read the assigned category and decide what to do next. The feature behind this is called structured outputs, and it has stable status.